A reply that asks for no tool should end a PHP `foreach ($runner as $message)` loop over the Claude SDK's beta tool runner, and it does when the code leaves the runner's state alone. That means no `pushMessages()` call when `$toolResults === []`. Whether a turn contains tool calls is found by scanning the message's content blocks for the class `BetaToolUseBlock`, with `$searchDocuments` as the tool here:

```php
foreach ($message->content as $block) {
    if ($block instanceof \Anthropic\Beta\Messages\BetaToolUseBlock) {
        $toolResults[] = [
            'type' => 'tool_result',
            'tool_use_id' => $block->id,
            'content' => $searchDocuments->run($block->input),
        ];
    }
}
```